**We're sizing the test set for a Claude-based feature now. Can I settle on the number of cases and decide how many times to run each one later?**

Decide both at the same time. Case count (n) and rep count (R, the repeated runs per case) are two knobs on the same dial, because both set the eval's noise floor, the half-width of the paired-difference 95% confidence interval. For a pass rate, that floor is roughly `1/sqrt(n·R)`, so the estimate depends on their product.

Budget cases and reps together when the set is sized, not afterwards. As a reference point, 25 cases × 2 reps gives about ±14 points and 100 cases × 2 reps gives about ±7, so pick the combination that can resolve the change you would ship on.